Code that inspects why a Claude response ended, by reading `stop_reason`, will find one value missing when it uses structured outputs on an earlier model. With Claude Fable 5.2, Claude Haiku 5.5, any other model numbered 5.5 or lower, or Claude Mythos Preview, a response to a request with a JSON schema never ends with `schema_enforcement_failed`. A branch that handles this stop reason therefore isn't reached on those models.